**Q: I'm reading through the Claude for Financial Advisors plugin for the first time. How is Claude supposed to learn the handling rules for a particular connected system?**

Through provider files. The `portfolio-rebalance-review` skill says every system that Claude reads itself follows the plugin's provider file for it, where there is one. Before its first call to such a system, Claude is told to list this directory:

```
${CLAUDE_PLUGIN_ROOT}/providers/
```

If the directory holds a folder named for that system, Claude reads every file in the folder and follows it for the whole read, not only for the first call. The check happens per system, ahead of the first call to each one.